Failed Jobs are the signal to monitor if you want to catch a broken server certificate renewal on a Helm deployment of a Claude Enterprise MCP tunnel. This applies to installs using a setup token or your own CA (certificate authority), where a new certificate is signed once 30 days or less remain. Point your alerting at the Jobs created by the CronJob that runs this renewal, `mcp-tunnel-cert-renew`.